**Same tool name, different computer use version**

Several computer use tool versions in the Claude API beta Messages endpoint (POST `/v1/messages`) share the name `"computer"`, so the `type` string is what tells them apart. Setting it to `"computer_20250124"` selects that version, which also needs the display's dimensions in `display_width_px` and `display_height_px`. A display number is the optional part: `display_number` can be omitted, given as a number, or set to null as shown here.

```json
{"type": "computer_20250124", "name": "computer", "display_width_px": 1280, "display_height_px": 800, "display_number": null}
```